**A company default plus a tighter rule for contractors**

An IT manager at a design agency wants every developer held to $500 a month, and outside contractors additionally held to $100 a day. Both rules are spend limits on the agency's Claude apps gateway, set through its admin API (served once the `admin:` block is in `gateway.yaml` and the gateway is restarted). Amounts are strings of USD cents.

The org-wide default of $500 per month for every developer:

```bash
curl -sS https://claude-gateway.internal.example.com/v1/organizations/spend_limits \
  -H "x-api-key: $GATEWAY_ADMIN_WRITE_KEY" \
  -H "Content-Type: application/json" \
  -d '{"scope": {"type": "organization"}, "amount": "50000", "period": "monthly"}'
```

The contractor cap uses the same endpoint and headers with this body:

```json
{"scope": {"type": "rbac_group", "rbac_group_id": "contractors"}, "amount": "10000", "period": "daily"}
```

That second request layers a $100-per-day cap on each member of the `contractors` group.